How does a model hold on to its earlier thinking when self-hosted Claude Managed Agents reaches it through a model gateway with `format: anthropic-messages`? The gateway comes first. Confirm that it passes on both `anthropic-beta`, a request header, and `thinking.block_binding`, a request field, since turns can fail otherwise. Once that check succeeds, open the server's settings file and set `inference.thinking_binding` to `true`.